**`nextFireAt` and `property_order`**

`nextFireAt` is an optional field that version 0.3.299 of the TypeScript Claude Agent SDK added to the CronCreate and CronList tool outputs. It gives the time of the next run in epoch milliseconds. `property_order`, added in the same version to the `elicitation` control request, lists a form's field names in the order that the MCP (Model Context Protocol) server gave them. It was meant for hosts whose transport keeps no JSON object key order.